Cashiers at a hardware-store chain ask an agent product questions while a customer stands waiting, so the developer wants quicker answers. In self-hosted Claude Managed Agents, an agent requests fast mode by setting `speed` to `"fast"` (the field is `Speed` in C# and Go).

Two separate conditions must both hold, and they fail at different moments. First, the server has to accept fast mode for the agent's model. If it doesn't, saving the agent fails with `fast speed not supported for model`. Second, the inference provider, the service answering the server's model calls, has to serve that model in fast mode. If it doesn't, the save goes through but the agent's turns can fail, here in front of a customer.

A successful save therefore confirms only the first condition. Unless the developer has confirmed both, `speed` should be left out.